You may want plugins from a third-party marketplace to update automatically in Claude Code, or want to stop automatic updates from a marketplace that has them on. Both changes are made one marketplace at a time, from inside a session. The setting sits in the menu that opens when you select the marketplace on the **Marketplaces** tab of `/plugin`.